`@claude steward` is the comment that a person with write access uses to start Claude's PR Steward where it doesn't start by itself on pull requests from a bot listed in `.claude/skills/steward/SKILL.md`. One case is a pull request that was already open when PR Steward was turned on for the bot. PR Steward can start there after the bot's next push, and the comment starts it sooner. Another case is a pull request from `github-actions[bot]`, which needs the comment.